A reporting tool in an analytics chatbot usually returns in a second but sometimes takes minutes. The developer searches for a flag in the tool definition that would make it run in the background.

No such flag exists on the Claude API: nothing in a tool's definition marks it as async. On a model that supports async tools, the application decides for each custom tool call whether to send a running result, a first `tool_result` with `"status": "running"` whose output follows later. Possible policies include:

* Answering every call of a slow tool with a running result.
* Sending a running result only if the tool hasn't finished after a few seconds.
* Letting Claude choose through a tool input of the developer's own, such as `run_in_background`.

The second policy suits this chatbot, since quick reports get an ordinary result and only slow ones go async.